Keeping Terraform state safe means limiting its readers to the pipeline that applies it, and storing it with encryption, versioning, access logs, access control and locking. For configurations that use the Anthropic Terraform provider, a remote backend should supply all of these. HCP Terraform is one example; GCS with a customer-managed key is another, as is S3 paired with a KMS key and least-privilege IAM.